Exact traffic figures aren't needed to ask Anthropic for more capacity on Claude Models on Google Cloud (Anthropic managed), but no field may be left empty. The reply comes from Anthropic Support by email to the contact address, and an organization can submit only once every 24 hours. The route is the **Request higher limits** form, opened from the Rate limits page of the Claude Console and submitted with **Send request**. HIPAA readiness, zero data retention (ZDR), or customer-managed encryption keys (CMEK) each rule out this form.